**I keep one `failed` flag per turn in my loop and skip all remaining calls once it's set. Is that right now that I've added the computer toolset next to the browser one?**

One flag is too coarse. With the beta browser and computer toolsets from the Claude Python or TypeScript SDK in the same request, a failure stays within its own toolset. The SDK's tool runner skips only the later calls in that turn to the toolset that failed, so a failed computer call doesn't cause the turn's browser calls to be skipped.

Mirror that in your loop by tracking failures separately for `browser` and `computer` in each turn. When you skip a call, answer it with the skipped-call text of the toolset it belongs to, since each toolset has its own.